"How to Find All Required Methods" is a four-step procedure in the Windows build-errors guide of the Zoom plugin for Claude, meant for listener classes built on Zoom Windows SDK interfaces. Open the SDK header file, such as `meeting_service_interface.h`. Search it for the interface class, such as `class IMeetingServiceEvent`. Look for all methods marked `= 0`, which are pure virtual, and implement every single one. The guide abbreviates what the header looks like:

```cpp
class IMeetingServiceEvent {
public:
    virtual void onMeetingStatusChanged(...) = 0;  // Must implement!
    virtual void onMeetingStatisticsWarningNotification(...) = 0;  // Must implement!
    // ... etc
};
```